Running Claude on Microsoft Foundry or Amazon Bedrock did not rule out a Rust client in December 2026. Those two platforms, along with Claude Platform on AWS and both variants of Claude Models on Google Cloud (Anthropic managed and Google managed), were all covered by the Rust SDK when it entered public beta on December 16, 2026. One warning came with that release: before version 1.0, a minor release might contain breaking changes.